**An agent that keeps calling tools forever**

Some Claude agent loops search, read, and search again without concluding. Halting such a loop from code ends the waste but leaves the user with nothing. Giving the model one turn of notice changes the outcome: told that only one call remains, it can answer with what it has. The two parts are a cap on calls per task, which is the crude stop, and a last-call message sent on the turn before the cap is reached.